A Claude API request can succeed with an untouched history and still be answered without one block's reasoning. This can happen on Claude Haiku 5.5, Claude Sonnet 5.5, Claude Sonnet 5.6, Claude Opus 5, Claude Opus 5.5, Claude Opus 5.6, and Claude Fable and Claude Mythos models when the thinking block came from a different account. No edit is involved, so repairing how the history is built changes nothing. One possible cause is account standing: the producing account has lost its good standing, and the API omitted its block.